**Choosing a replay for each preserved-thinking question**

Testing whether history edits invalidate thinking blocks on Claude models with preserved thinking (such as Claude Haiku 5.5) breaks into four jobs, each run on a `captures/` folder holding one conversation per file. To validate the capture and see the plan with nothing sent, pass `--dry-run`. To mark breaks for free on the token-counting endpoint, pass `--yes --count-tokens --mode error`. For the replay in which mismatched blocks are dropped, use `--yes --json probe.json`. For the 400 text produced by `prefix_mismatch_behavior` "error", use `--yes --mode error`. All four are invocations of the Python script `drop_block_probe.py`.